**`->raw` in the Claude API PHP SDK**

`->raw` returns the HTTP response of a Claude API call in the PHP SDK. There is no `withRawResponse()` method. The methods under `->raw` differ in how they take input: they accept one array of the usual camelCase keys, such as `'maxTokens'`, and not named arguments. Calling `parse()` on the response gives the normal result.

```php
$response = $client->messages->raw->create([
    'model' => 'claude-opus-5-6',
    'maxTokens' => 1024,
    'messages' => [['role' => 'user', 'content' => 'Hello']],
]);

$message = $response->parse();
```